# Briefing: what `anthropic_skills` returns

**What it is.** `anthropic_skills` is a data source in the Anthropic Terraform provider, whose official source address is `anthropics/anthropic`. The provider is in public beta. The data source retrieves a list of skills, optionally shaped by the arguments `max_items` and `source`, and exposes them through `items`, a read-only Attributes List.

**What each entry contains.** Every skill in `items` has six read-only attributes: `id`, `display_name`, `source`, `latest_version_id`, `created_at` and `updated_at`.

**Dates.** Two strings give a skill's history as ISO 8601 timestamps. The time of creation is in `created_at`, and the time of the most recent update is in `updated_at`.

**Values that are always present.** Two attributes are always set, each for its own reason:

- `display_name` is filled in even when the creator supplied none, because it is then derived from the `name` in the SKILL.md frontmatter. It is a single-line, human-readable label of up to 255 characters.
- `latest_version_id` exists because no Skill has fewer than one version. It identifies the newest Skill Version, the one that `latest` references resolve to.

**One caution.** Being always set does not make `display_name` unique; several skills can carry the same label.

A report of label, newest version and last update might read:

```hcl
data "anthropic_skills" "report" {}

output "skill_report" {
  value = [
    for s in data.anthropic_skills.report.items :
    "${s.display_name} ${s.latest_version_id} ${s.updated_at}"
  ]
}
```